Iterating on a Claude app's eval results is practical only when turnaround is fast, meaning minutes for a complete pass over the test cases instead of hours. Concurrency delivers that speed: many cases run at the same time, with a cap on in-flight requests placed close to the account's rate limit. A Python runner can enforce the cap with something like an `asyncio.Semaphore`.